Per request or per agent: those are the two levels at which a developer can arrange for a Claude model to get guidance from a higher-intelligence model mid-generation. At the agent level, Claude Managed Agents reads `advisor` from the `multiagent` block, set to `{"type": "enabled", "model": ...}`. At the request level, the Messages API looks in `tools` for a definition with this type and the advising model (only these two fields are shown):

```
"type": "advisor_20260301",
"model": "claude-opus-5-5"
```

Both forms turn on the advisor, which is in beta on each API.